Three models with input prices of $2, $4, and $8 per million tokens can all charge $0.20 for cached input, since each applies a different fraction. Claude Sonnet 5 takes 10% of $2, Claude Opus 5.6 takes 5% of $4, and Claude Fable 5.2 takes 2.5% of $8. The 5% share also covers Claude Opus 5.5, Claude Sonnet 5.6, and Claude Sonnet 5.5, while 2.5% extends to Claude Mythos 5.2, Claude Fable 5.1, and Claude Mythos 5.1. This model-specific fraction is the prompt cache read rate.